**Q: I've listed the volunteer documents I want from Claude. Is the list enough, or should I say more? I'd really like to avoid rewriting everything afterwards.**

Add program specifics and style instructions, as the example prompt in Claude Academy's volunteer management use case does. That prompt tells Claude that volunteers range from college students to retirees, that most commit 2-4 hours per week, that background checks are required for all roles along with role-specific training, and that the program serves 200 students across 3 schools. It closes by asking for clear formatting, a warm but professional tone, and practical guidance that both volunteers and staff can follow. Your worry about rewriting is addressed in its last line: "Make these documents detailed enough to use immediately without extensive revision."